An organization admin credential, such as one used to manage workspaces and federation rules on the Claude API, should not sit long-term on a shared runner. The Anthropic Terraform provider isn't the only component that sees the environment during a run. Provisioners can read credentials from it, as can external data sources and any other provider in the same configuration.